Most sessions in a podcast-editing assistant never touch the chapter-marker export tool. The developer, working with Claude Fable 5.1, wonders whether this seldom-used tool has to be held as rigidly as the everyday trimming tools so that earlier reasoning stays valid.

Preserved thinking treats it differently if it is declared with `defer_loading: true`. The Claude API's prefix check, which confirms that the conversation before a replayed `thinking` block is unchanged, compares tools by name, description and `input_schema`. A `defer_loading: true` tool sits outside that comparison.

The exemption ends as soon as something references the tool. From that point the export tool is part of the comparison, and its text should stay frozen for the rest of the conversation. Editing a compared tool's description or schema invalidates the thinking minted before the edit, reported as `prefix_binding_mismatch` with `pattern=tool_schema_changed`.